**Seeing both a tool's arguments and its result in a Claude Code hook**

To inspect what a tool was asked to do together with what it returned, read the input of a Claude Code `PostToolUse` hook. The arguments arrive in `tool_input` and the result in `tool_response`, each shaped according to the tool. A script should expect a plain string of error text in `tool_response` when the call failed. Fields such as `session_id`, `transcript_path`, `cwd`, `permission_mode`, `hook_event_name`, `tool_name` and `tool_use_id` identify the session and the call, and MCP tools also bring an `mcp_server` object. This excerpt comes from a `Write` call:

```json
{
  "tool_name": "Write",
  "tool_input": { "file_path": "/path/to/file.txt", "content": "file content" },
  "tool_response": { "filePath": "/path/to/file.txt", "type": "create" }
}
```